An academic advisor keeps meeting sophomores who juggle classes, a job and an internship search, and who get stuck on coursework long after office hours end. She wants to know whether any study tool was designed with those students in mind.

StudyFetch, a learning platform built on Claude, describes this as its founding problem. In Anthropic's case study, CEO and co-founder Esan Durrani contrasted high school and middle school, when "your entire life is school," with college, when internships and jobs enter a student's life. "When it's 3:00 in the morning your professor isn't going to respond, you need help," he said, and that is when an AI tutor becomes critical. He also separated StudyFetch from quick-answer tools: "We're not just building a generator that solves one problem in three seconds." The stated aim is a platform where students spend hours actually learning and understanding the material.